# How Claude Code's `-p` mode differs from an interactive session

Non-interactive mode in Claude Code, started with `claude -p "your prompt"`, runs once and prints the result, and it behaves differently from an interactive session in two ways. MCP servers, which connect Claude Code to external tools such as GitHub or a database, can't prompt when they need OAuth. Approvals granted interactively also don't carry over. For non-interactive and CI runs, prefer API-key authentication (`ANTHROPIC_API_KEY`) and MCP servers configured with tokens in environment variables.